**Q: I'm reviewing how the Claude for Financial Advisors plugin handles references. How are citations supposed to look in the CAISey onboarding example?**

The plugin tells Claude to keep the bracketed numbers in the answer from CAISey, CAIS's assistant. Under the answer, Claude gives each number's citation once, taking it from that answer's own `citations` list. The form is the one set by the "Reading an answer" section of the plugin's `ask-caisey.md` file:

```
[1] [CAIS citation <citation_id>: <file_name>, page <pages>]
```

Each line pairs a bracketed number from the answer with its citation ID, file name and pages.